**Do I have to install QEMU separately for Claude Cowork on Ubuntu, or does it come along with the app?**

That depends on how you installed Claude Desktop on Linux (beta). Installing it with `apt install` from Anthropic's apt repository brings in QEMU and the supporting packages automatically, so nothing extra is needed. Once the repository is set up, the install command is:

```
sudo apt update && sudo apt install claude-desktop
```

If you installed the downloaded .deb file directly, you have to add the packages yourself, and the list differs between x64 and arm64. Claude Cowork uses QEMU for virtualization, which is needed only when Claude runs commands on your computer. The apt route is the recommended one, since downloading the .deb doesn't opt you into regular package updates.